**Q: My agent sometimes asks for one tool, waits for my result, and only then asks for the next one, even though it could have asked for both up front. Is something broken?**

Nothing is necessarily broken. On the Claude API, current models usually make parallel tool calls (several calls in one assistant turn) on their own when a request clearly needs more than one tool. `claude-sonnet-5-5` did so in the Claude Cookbook's recorded weather-and-time run. On other prompts or models, though, Claude may send a single call and make the second only after the first result comes back.

The cost is an extra request/response round trip for each sequential call. Check that you haven't set `disable_parallel_tool_use`, which turns parallel calls off. If the pattern persists, one option is a batch tool, a meta-tool that wraps several invocations of your other tools.